Before her team connects anything new to Claude, an operations manager likes to know how far it reaches. Her marketers use Klaviyo, and she asks a simple question: how many things can this connection do, and which parts of the account does it touch?

The listing for the Klaviyo plugin in the Claude marketplace answers with a list of 24 tools, the named actions that the plugin provides. They cover account details, campaigns, catalog items, events, metrics, flows, lists, segments, images and profiles.

She can sort them by reading the names. Sixteen begin with `get_`, such as `get_account_details` and `get_flows`, and one is `query_metric_aggregates`. The other seven name actions: `create_campaign`, `assign_template_to_campaign_message`, `upload_image_from_url`, `create_profile`, `update_profile`, `subscribe_profile_to_marketing` and `unsubscribe_profile_from_marketing`.